# Runbook: refusals, errors and partial results from the Claude Agent SDK for TypeScript

| What you observe | Version | Explanation |
|---|---|---|
| An error with `code: 'SESSION_NOT_FOUND'` | 0.3.352 | `renameSession()`, `tagSession()` or `deleteSession()` did not find the session |
| `setMcpServers()` rejects a server | 0.3.352 | That server's `type` is empty or null |
| `AbortError` and no process | 0.3.349 | `options.abortController` was aborted before `query()` ran, so Claude Code was never started |
| The process stops immediately and `SpawnOptions.signal` aborts | 0.3.349 | The SDK refused the session, as when Claude Code is too old; the immediate stop applies on macOS and Linux |

Three further situations look like faults and need more context.

A tool call that a `PreToolUse` hook deferred may be refused. Version 0.3.349 introduced this for non-streamed responses, such as one that follows a failed stream, when other calls share the response. Claude is told to retry the call by itself.

A quiet session may be waiting. In unattended retry mode (`CLAUDE_CODE_RETRY_WATCHDOG`), 0.3.348 added `usage_limit`, with `rate_limit_type` and `resets_at`, to the `SDKAPIRetryMessage` sent while a usage limit has yet to reset.

A rewind may be incomplete. Version 0.3.347 made `rewindFiles()` skip a file whose backup failed and files created since, counting both in `skippedLinks` and omitting them from a dry run's `filesChanged`. Read `skippedForFailedBackup`, also present on dry runs, for the number of files left alone because a backup had failed.